A product manager at a fitness company asks for "video in our app" and cannot decide between two similarly named Zoom toolkits. The `choose-zoom-approach` skill in the partner-built Zoom plugin, in Anthropic's knowledge-work-plugins repository, has guardrails against picking the wrong one in either direction. The Meeting SDK is its choice for embedding Zoom meetings into an app, and the Video SDK is its choice for building a fully custom video experience.

Claude is told: "Do not recommend Video SDK when the user actually needs Zoom meeting semantics." It is also told: "Do not recommend Meeting SDK when the user needs a fully custom session product." If her classes must behave as actual Zoom meetings, the Video SDK is ruled out. If she wants a fully custom session product for the classes, the Meeting SDK is the one ruled out.